`URI.create(...).toURL().openStream()` gives an `InputStream` over content at a URL, and the Anthropic Java SDK accepts that stream for a Claude API file upload. Pass it to `value(...)` on the builder of `MultipartField`, the SDK's class for file arguments, then add `filename(...)` and `contentType(...)`. `URI` is imported from `java.net`, and `client` is an `AnthropicClient`.

```java
FileUploadParams params = FileUploadParams.builder()
    .file(
        MultipartField.<InputStream>builder()
            .value(URI.create("https://example.com/path/to/file").toURL().openStream())
            .filename("document.pdf")
            .contentType("application/pdf")
            .build()
    )
    .build();

FileMetadata fileMetadata = client.files().upload(params);
```